Agility CMS is a plugin listed in the Claude marketplace for working with the content management system of the same name. According to its listing, the plugin lets a user find, write, publish and model content in Agility CMS, build pages, and wire up front ends. It does this work through the official Agility CMS MCP (Model Context Protocol) server, and it operates with the permissions of the user's own Agility account.